A studio is building a hint assistant for its role-playing game. One Claude prompt reads design notes and writes a lore encyclopedia, and players' questions are answered from it. The developer edits that writing prompt and grades the answers.

The `/claude-api hillclimb` workflow, which improves a Claude-powered app by repeatedly running a fixed eval (a scored test set), reading failures and changing something, has a check for this shape before round 1. The lever, meaning the prompt being tuned, doesn't produce the score directly. It builds an artifact through a stochastic generation step, and the eval scores reads against that artifact. Memory stores, retrieval indexes and synthesized corpora all fit the pattern.

So the artifact's build variance is measured first: regenerate the baseline encyclopedia two or three times with the prompt unchanged, score each version identically, and look at the spread.